# Review Checklist for a Draft Math Lesson from `k12-lesson-plan-creation`

These checks come from the math reference of Anthropic's `k12-lesson-plan-creation` skill, included with Claude for Teachers. They suit a final read of a draft plan and worksheet.

**Standards**
- If the Learning Commons Knowledge Graph was connected, grounding used the Mathematics section of `references/learning-commons-kg.md`.
- If it was not connected, the plan rests on best knowledge and carries the disclaimer footer.

**Visual scaffold**
- At least one `data_table`, `number_line` or `fill_table` organizer is registered in `shared`.
- It appears in the lesson plan next to a rationale written for the teacher.
- A blank `fill_table` or an unmarked `number_line` that students work on is on the worksheet.
- No worked reference table revealing the operation or answer structure is on the student page, because printing it gives away the thinking.

**Problem coverage** (a structural case is one of the distinct forms a standard's problems can take)
- No case lives only in the SWBAT learning goal, an anticipated challenge, a teacher move or the Discuss notes. Prose mentions do not count.
- The baseline case is present alongside the hardest one; a set of only hard problems fails just as a set of only easy ones does.
- No required case has been moved to an optional extension or bonus, where most students would miss it.
- Where the standard or SWBAT refers to rational numbers, a required problem uses fractions or decimals, since whole numbers alone do not cover that domain.
- The plan says once which problem, counting the exit ticket, carries each case, so a gap shows at a glance to both Claude and the teacher.